`Message` is the response type for a non-beta Messages call, one made through `client.messages()`, in the Claude API Java SDK. It is imported from `com.anthropic.models.messages`, and the same package supplies the request type `MessageCreateParams` along with `Model` and `StopReason`. All four imports share one prefix:

```java
import com.anthropic.models.messages.Message;
import com.anthropic.models.messages.MessageCreateParams;
import com.anthropic.models.messages.Model;
import com.anthropic.models.messages.StopReason;
```